**Case comparison: four developers, one latency workflow**

The claude-api skill's `/claude-api latency-optimize` workflow takes a different shape for each person who uses it on a Claude API application.

| Developer | What they want | What they receive |
|---|---|---|
| Ana | One question answered about a parameter | A direct answer |
| Ben | One idea, caching, tried out | A measurement of that idea |
| Chidi | Options, or a link to read | A list, or the right page |
| Dara | A search while she is away | An unattended run |

All four are using the workflow as intended. They decide which changes are looked at, the depth, the frequency of check-ins, the form of the answer and the stopping point. Ben's trial is fitted to the testing and measurement his project already has.

Six ground rules stay constant across these cases, because they protect the result. Two of them show up clearly here.

Ana's answer concerns a fact that can change. Parameters belong to that category, along with availability, headers, limits and prices, so the answer is drawn from a documentation page fetched in the current session and not from memory or the latency guide. If the page contradicts the guide, the page wins.

Ben and Dara may end without a speedup. Should the difference in Ben's caching trial fall inside the noise of the measurement, he is told "can't tell". Should Dara's search turn up nothing worth adopting, her report says "no changes recommended". Each of those statements is a valid result.